`"budget": null` removes the budget from a Claude Managed Agents session, which is one of two ways to resume a session paused at its cap:

```json
{ "budget": null }
```

The other way is to set a new budget. Its value has to be above the list cost that the session has consumed, and it may be either higher or lower than the old cap. An accepted update of either kind resumes the paused work automatically.